**Q:** Several launcher-related codes show up at the end of the `[SSH] Whether conversations on <host> may be resumed here:` line in Claude Desktop's `main.log`. How do I tell them apart?

**A:** For Linux and macOS SSH hosts, start with these two groups. `install_lacks_launcher`, `host_goes_by_launcher` and `launcher_file` share a single meaning: the host has a launcher that locates Claude Code by itself.

`launcher_not_told` is a different result with three possible causes. The host's managed settings can't be read, the launcher those settings name can't be used, or the host gave no answer about it. Use the newest matching line in the device's log, since that is the one that gives the result.